**Worked example: side research in a TypeScript monorepo with Claude Code**

Anthropic's guide to Claude Code subagents describes building a new feature in a large TypeScript monorepo. The implementation is the main work, yet side tasks keep appearing: tracing how an existing service handles auth, finding the shared util for date formatting, and checking whether the design system already has a component close to what is needed. None of them needs the full project context.

**Checking the signals.** A subagent is an isolated Claude instance with its own context window that returns only its result. The guide's rule of thumb treats three or more independent pieces of work, or exploration of ten or more files, as a strong signal to use subagents, and this case has three side tasks. Where sub-tasks have no dependencies between them, parallel subagents generally finish sooner. If the research means reading dozens of files, delegation also delivers synthesized findings to the main conversation in place of raw content.

**Knowing what is available.** Among Claude Code's built-in subagent types, Explore agents are optimized for fast, read-only code search. Plan agents research a codebase before presenting an implementation strategy, and general-purpose agents take on complex multi-step tasks.

**Making the request.** Asking in conversation is the most flexible method, and it works in the terminal, VS Code, JetBrains, the web and desktop applications. One of the guide's patterns covers the auth question: "Use a subagent to explore how authentication works in this codebase."

**While it runs.** Should the subagent take a while, the developer presses Ctrl+B to move it to the background and carries on with the conversation. The `/tasks` command lists background work, and results appear automatically on completion.